Unified mode is the Zoom RTMS connection layout that uses one connection for all media. The Zoom plugin's RTMS connection reference, kept in Anthropic's knowledge-work-plugins repository, describes it as best for real-time audio+video streaming or muxing (combining the streams) where sync matters. Its alternative is Split mode, which opens one connection per media type and which the reference prefers for most use cases.